A chemistry teacher names every lesson page in the same pattern and lays each one out in a fixed order. He likes the idea of an assistant drafting new lessons in his notes, but he worries that it will ignore his habits and leave him pages to reformat.

His notes are in Roam Research, a networked note-taking tool, and the Roam Research connector for Claude addresses this concern. According to the connector's listing on claude.com, Claude loads a graph's guidelines at the start of work in that graph. The guidelines include the user's naming conventions, page structure and recorded preferences. The stated purpose is that Claude's reads and writes match how the user actually uses Roam "instead of imposing a generic format." One of the connector's tools is named `get_graph_guidelines`.